Two employees of the same customer company trigger Claude API requests through your product: which ID goes on each? Both carry the same one. Attribution is per end customer, so the company as a whole has one record and its individual people don't get their own. If your own staff also call Claude as your organization's own usage, those requests need no such ID. The per-customer record in question is the user profile.